**Netlify Skills: a platform reference packaged for Claude Code**

Netlify Skills is a plugin for Claude Code, listed on the Claude plugin marketplace. Its stated purpose is to provide comprehensive knowledge of the Netlify platform directly in Claude Code.

The unit of knowledge in the plugin is the skill, a reference on part of the Netlify platform that Claude can draw on while it helps with a task. According to the marketplace listing, the plugin bundles 12 such skill references, which the listing describes as factual and up to date and as covering the full Netlify ecosystem.

The areas named in the listing fall into a few groups. For running code, there are serverless functions and edge functions. For storing data, there are Blobs object storage and managed Postgres, which Netlify calls Netlify DB. Content delivery and user input are represented by Image CDN, caching and forms. Setting up and shipping a project is handled through configuration, CLI and deployment, and framework adapters. AI Gateway completes the list.

Loading in Netlify Skills happens on demand: each skill is brought in when it is relevant to the work under way. A request about object storage, for example, calls for the material on Blobs, while a request about a Postgres table calls for the material on Netlify DB. The listing says that this arrangement gives Claude precise guidance on modern Netlify patterns, APIs and best practices.